The design sketch for a publisher's company-wide staff roster has a table called "credentials per imprint". The plan is to email the administrator of each imprint's Claude organization, collect a secret from each one, and loop over them.

The table can go. The imprints are linked organizations under one parent Claude Enterprise organization, and in the Compliance API a Compliance Access Key that covers the parent organization returns directory data from every linked organization underneath it. A single key reaches the entire tree.

The roster first calls `GET /v1/compliance/organizations`, which returns every organization the key covers. It then takes each record's `uuid` and calls `GET /v1/compliance/organizations/{org_uuid}/users` with the same key. The first call requires the `read:compliance_org_data` scope and the second requires `read:compliance_user_data`, so the one key is created with both.